**Q: Why would anyone cap how much work an agent does in a day?**

Some people do it so that humans can meaningfully engage with the work. Anthropic's article "Building effective human-agent teams" notes that they set guardrails around how much work agents should do per day. Such guardrails ensure that humans maintain skills that are important to them and that the number of items requiring human review stays sustainable. The article also describes a different approach: some people have agents on their team whose sole role is deciding how to batch and elevate only the most important communication for the human members.